The destination check in the vendor-agreement-review skill (commercial-legal plugin, anthropics/claude-for-legal) runs before any output is produced. If the user has named a destination, such as a channel, a distribution list, a counterparty or "everyone," Claude is to ask whether it is inside the privilege circle, the set of recipients who can see the work without its legal protection being lost. According to the skill, public channels, company-wide lists, counterparty or opposing counsel, vendors, and clients (for work product) waive the protection.